**Claude Security plugin: trust model**

The Claude Security plugin for Claude Code states its trust model, meaning its assumption about what can be relied on, in one line of its security policy: "The code you scan is trusted." The plugin makes no attempt to stop a hostile repository from influencing a scan. In keeping with that assumption, the policy places anything downstream of a hostile repository out of scope for security reports.